**Prompt checks stopped after my Inference hooks server started rejecting large uploads. How are the two connected?**

Through the circuit breaker. Whenever your AI security server rejects a file frame, Anthropic counts a webhook failure, and an HTTP `413` is a failure like any other. Outside shadow mode those failures count toward the circuit breaker, and a trip stops prompt checks as well as file checks.

There's a second cost. If your failure handling setting is **Allow the request**, each rejected file proceeds uninspected. To actually block a file, accept the body and answer HTTP 200 with a deny verdict:

```json
{
  "action": "deny"
}
```

Raise your server's body limit, or have an Owner lower **Largest file size (MB)**. This applies to Claude Enterprise organizations using file checks, which are in beta.